**I'm the Admin of our Claude Console org. Do I also need to give myself the Billing or Developer role to manage payments and API keys?**

No. The Admin role in the Claude Console can already perform all actions available to the User, Developer, and Billing roles. That covers Developer actions such as managing API keys and webhook endpoints, viewing session traces, and downloading files, along with Billing actions such as managing billing details and viewing usage and cost data.

On top of those, an Admin can manage users and their role assignments, so you are the person who decides which of the six roles (User, Claude Code User, Limited Developer, Developer, Billing, or Admin) each teammate holds.